**The `events` list is refused as a unit**

The `events` list in a Claude Managed Agents (beta) send request is rejected whole when the server refuses one of its entries. That matters for tool results going to threads of a workflow run, an execution of an agent-written workflow, because a late result can return 400. Send each result separately, as in this Python loop over your own `(call_id, text)` pairs:

```python
for call_id, text in finished_calls:
    try:
        client.beta.sessions.events.send(
            session_id,
            events=[
                {
                    "type": "user.custom_tool_result",
                    "custom_tool_use_id": call_id,
                    "content": [{"type": "text", "text": text}],
                },
            ],
        )
    except anthropic.BadRequestError as error:
        print(f"Result refused: {error.message}")
```